**Q: My provisioning script assigns `developer` to new engineers through the Admin API in our Console org. I assumed roles are the same everywhere, so I can point it at our Claude Enterprise org unchanged, right?**

No. The five roles `user`, `claude_code_user`, `developer`, `billing` and `admin` belong to Claude Console organizations. A Claude Enterprise organization (one on claude.ai) has its own, different set of organization roles. Through the API, you can assign just two roles there: `user` and `managed`. Change the script so that, when it targets the Enterprise organization, the role it assigns is one of those two values and never `developer`.